`multiagent` in an `agents.update()` request for Claude Managed Agents (beta) leads to one of three outcomes. Left out of the request, the agent's stored block is kept in full. Sent with a different type from the stored one, it replaces the whole block. Sent as `multiagent_20261001` to an agent that already has that type, it is merged into the stored block level by level, and every object in the request needs its `type`, as both objects here have:

```json
{"multiagent": {"type": "multiagent_20261001", "workflows": {"type": "disabled"}}}
```